The 200 response of Update Agent (`POST /v1/agents/{agent_id}`) in the Claude Managed Agents beta contains the agent object. It identifies the agent with `id`, such as `agent_011CZkYpogX7uDKUyvBTophP`, along with `type: "agent"` and `version`. Its configuration fields are `name`, `description`, `system`, `model`, `tools`, `skills`, `mcp_servers`, `metadata`, `multiagent` and `execution_identity`. It also includes `created_at`, `updated_at` and `archived_at`.